An Agent Skill for tabular data should load when someone wants to explore a spreadsheet, whether or not they name the format. One wording that aims for this reads: "Analyze CSV and tabular data files — compute summary statistics, add derived columns, generate charts, and clean messy data. Use this skill when the user has a CSV, TSV, or Excel file and wants to explore, transform, or visualize the data, even if they don't explicitly mention "CSV" or "analysis."" That text is the improved `description` in the Agent Skills CSV example, replacing `description: Process CSV files.` in `SKILL.md`.